An old one-turn reminder can sit in `messages` for the rest of a Messages API conversation without adding input tokens and without the model receiving its text. That happens to a system message sent with `clear_at: "next_user_message"`, under the beta header `mid-conversation-system-clear-at-2026-08-21`, as soon as a `role: "user"` message appears after it. From that request onward the turn-scoped message is described as cleared, even though it is still present in the array.